A running MCP tunnel stack in Claude Enterprise can hit a certificate trust error that you fix through the forward proxy instructions. Enter them at the step **Choose what the forward proxy inspects**. Later, **Continue the deployment** offers more than one case, and the one to pick for a tunnel client error is the running stack. The log message that calls for this path is `certificate signed by unknown authority`.